Pub quiz hosts generate question rounds with a tool on `claude-opus-5-5`. Testing turns up a refusal with no credit token attached, a case that the developer's Python retry code never anticipated.

Fallback credit (Claude API beta, header `fallback-credit-2026-07-01`) discounts a retry on another model only when it sends the refusal's `fallback_credit_token`. Without one, recovery skips both token-bearing attempts and keeps just the plain resend at the normal price. Even that resend is dropped if the refused response contains `server_tool_use` or `mcp_tool_use` blocks, since the tools would run again.

```python
details = response.stop_details
token = details.fallback_credit_token
attempts = []
if token:
    if details.fallback_has_prefill_claim is not False:
        attempts.append(([*messages, continuation(response.content)], token))
    attempts.append((messages, token))
types = {block.type for block in response.content}
if types.isdisjoint({"server_tool_use", "mcp_tool_use"}):
    attempts.append((messages, None))
```

Here `continuation` turns the partial response into an assistant message. With no token and server tool blocks present, `attempts` stays empty and nothing is resent.